`src/proxy.ts` in the road trip planner quickstart (anthropics/claude-quickstarts) makes every `/api/*` request prove that it comes from the app's own page. It refuses a request in three cases: the `Host` is neither loopback nor listed in `ALLOWED_HOSTS`, the `Origin` does not match `Host`, or the browser marks it `Sec-Fetch-Site: cross-site`. The aim is to stop other web pages and DNS rebinding pages from creating Managed Agents sessions on the developer's Anthropic credentials. When the app is served from a public hostname, `ALLOWED_HOSTS` should be set to that hostname.